Local file access in Claude Cowork lets Claude read and write files in folders that the user has connected on their computer. A session in the cloud reaches those files under three conditions: only while Claude Desktop is open, only for folders the user has connected, and only with the permissions the user has already set. Local connectors also need the desktop app open, and that includes plugins that use local connectors.